Finding which contractors received USD 600 or more means checking the ledger, PayPal and Stripe, listing the 1099-NEC candidates, and noting in a separate action list every record with no W-9 or EIN. That year-end 1099 prep is one of two jobs handled by a skill in Anthropic's Small Business plugin; the other job is a quarterly estimated tax figure based on year-to-date ledger net income. The skill that does both is tax-season-organizer.